**Q: Just checking: when I approve the next change in single-agent-loop, that lets Claude build it and run the agreed evals, but a rerun still needs my okay?**

Correct. Under Anthropic's single-agent-loop skill (anthropics/single-agent-loop-kit), a yes to the next change covers building it and running its agreed evals once each. It does not cover a rerun or keeping the change, and any spend that a result leads to afterwards, such as more reps (repeat runs of a task), needs its own yes.

Claude does not stop a second time between building the change and running those evals. It does write one line before the run starts, without waiting for an answer, saying what it exercised with no model (unit tests, an offline run) and what the paid run will be the first to exercise.